**`/chat/messages/bookmarks` and `/chat/messages/schedule` in the Zoom Team Chat API**

These two paths cover bookmarks and scheduled messages in the Zoom Team Chat API. On the bookmarks path, GET lists bookmarks and PATCH adds or removes one. On the schedule path, GET lists scheduled messages, and DELETE with a `{draftId}` deletes a scheduled message. The operation IDs, as given in the `team-chat.md` reference of the Zoom plugin in anthropics/knowledge-work-plugins, are:

```
GET    /chat/messages/bookmarks           fetchBookmarks
PATCH  /chat/messages/bookmarks           addOrRemoveABookmark
GET    /chat/messages/schedule            listScheduledMessages
DELETE /chat/messages/schedule/{draftId}  deleteScheduleMessage
```